**Claude Enterprise: is `write:members` enough to set a user to `managed`?**

My integration already has the `write:members` scope. I figured that covers every role change for members of our Claude Enterprise organization.

**Answer:** It does not cover a change to `managed`. For Claude Enterprise organizations, the Claude API's Update User endpoint (`POST /v1/organizations/users/{user_id}`) accepts two roles, `user` and `managed`. Changing a User's role to `managed` requires the `write:rbac_groups` scope in addition to `write:members`, so your integration needs both permissions before it sends this body:

```json
{"role": "managed"}
```

Roles such as `developer`, `billing` and `claude_code_user` are accepted for Console and API organizations, and they aren't among the Enterprise values.